**Same type, different result: field versus local variable**

Two declarations of `List<Book>` can behave differently when the Claude Java SDK builds a JSON schema for structured outputs. Declared as a local variable inside a method, the type gives no valid schema. Declared as a field, such as `public List<Book> books;` in a class named `BookList`, it does give one, because class metadata keeps the generic details of fields. In other scopes Java discards those details, a language behavior known as generic type erasure.